`ChatManager` is an example class in the Zoom plugin's chat guide for the Zoom Video SDK for Web. Its `init()` gets the chat client, registers listeners for `chat-on-message`, `chat-privilege-change`, `chat-file-upload-progress` and `chat-file-download-progress`, and loads history with `getHistory()`. The handlers `onMessageReceived`, `onPrivilegeChange`, `onUploadProgress`, `onDownloadProgress` and `renderMessages` are left for the app to override or implement.

```javascript
init() {
  this.chatClient = this.client.getChatClient();
  this.setupEventListeners();
  this.loadHistory();
}
```